# Worked Example: One Query Through a TypeScript MCP Client

Suppose a Model Context Protocol (MCP) server offers an imaginary tool called `list_books`, and a user types "Which books do you have on gardening?" into the TypeScript client from the "Build an MCP client" tutorial (2026-07-28).

**First request.** `processQuery` adds the question to `this.messages` and sends the conversation to Claude over the Messages API. Assume the response has `stop_reason` set to `tool_use` and one `tool_use` block naming `list_books`.

**Running the tool.** The block's `input` becomes `toolArgs`, and the client awaits `this.mcp.callTool({ name: toolUse.name, arguments: toolArgs })`. That method checks the result against the tool's declared schema.

**Using structured data.** Assume the result's `structuredContent`, the field holding data that an application can use directly, is an array of three entries. `Array.isArray(result.structuredContent)` is true, so the output gains `[list_books returned 3 items]`.

**Building the answer block.** The helper `toolResultContent` converts MCP content into Messages API content, and MCP's `isError` becomes `is_error`:

```typescript
toolResults.push({
  type: "tool_result",
  tool_use_id: toolUse.id,
  content: toolResultContent(result),
  is_error: result.isError === true,
});
```

The tool succeeded, so `is_error` is `false`.

**Extending the history.** Claude's message goes in first, and one user message with the results follows:

```typescript
this.messages.push({ role: "assistant", content: response.content });
this.messages.push({ role: "user", content: toolResults });
```

**Second request.** Assume that this response stops with `end_turn`. Any value other than `tool_use`, `max_tokens` or `refusal` is taken as a complete reply, so the loop ends and the collected text is returned. The client inspects `stop_reason` on every pass, since a refused or cut-off reply might otherwise pass for an empty answer.